**The `anthropic_beta_vault` resource: purpose and schema**

Anthropic's Terraform provider manages an Anthropic organization and its Claude Managed Agents resources as code. It is installed from the source address `anthropics/anthropic` and is in public beta, so breaking changes may require updates to a configuration. One of its resources, `anthropic_beta_vault`, represents a vault, which is a store of credentials for use by agents during sessions.

The schema divides into three groups: arguments that must be written, arguments that may be written, and attributes that can only be read.

The required group has a single member. `display_name` is a String that gives the vault a human-readable name, and it must be 1-255 characters long.

Three arguments are optional, and each has a different type. `metadata` is a Map of String, `deletion_protection` is a Boolean, and `betas` is a List of String. The last of these concerns the `anthropic-beta` header. Values placed in `betas` are sent in that header in addition to two other sources of values: `managed-agents-2026-04-01`, which is always sent, and the `betas` set on the provider itself.

Four attributes are read-only, and all of them are Strings. `id` holds the vault's unique ID, which takes the form `vlt_...`. Both `created_at` and `updated_at` are timestamps in RFC 3339 format. `archived_at` records when the vault was archived, and it is null for a vault that has not been archived.